**Q: I installed a language server for a Claude Code plugin. How do I know Claude Code will be able to find it?**

A code intelligence plugin, which connects Claude Code to a language server, needs the server's binary on the `PATH` of the shell you start `claude` from. Run the check in that same shell. For TypeScript, the check is:

```
which typescript-language-server
```

In PowerShell, use this instead:

```
Get-Command typescript-language-server
```

Swap in your language's binary name, such as `gopls` for Go or `clangd` for C/C++. If the binary turns out to be missing, the plugin's README gives the command that installs it.